**The Skills page in claude.ai and the Claude desktop app**

Your skills page is where you switch on a custom skill once you have uploaded it. A custom skill is a folder containing a `SKILL.md` file of instructions that Claude loads when a task matches the skill's description. In claude.ai, the page is at claude.ai/customize/skills/yours. In the Claude desktop app, select **Customize** in the sidebar and then **Skills**. Some sidebars show **Plugins** instead, and in that case you select **Plugins**. Find the uploaded skill and turn it on.